**Stopped at the third rejection**

Three rejected proposals for network rules, counted since the session was last resumed, are enough by default for the reviewer in the openshell-policy reference of anthropics/claude-quickstarts to stop a Claude Managed Agents session. With proposals off every request is rejected, which means an agent that keeps asking is halted on its third try. A session can also be stopped sooner, at the first decision carrying a listed code, by default `suspicious`, which the Claude reviewer uses. The count is `max_rejections` and the codes are `stop_on`, and both belong to `breaker` in `agentpolicy.yaml`.